A beekeeping advice app wants to add a blank reply card the moment the agent begins answering. Its first attempt checks for a top-level type of `agent.message` and reads a top-level `id`, so the card shows up only when the answer is already finished.

On a Claude Managed Agents stream opted in to event deltas (beta) through `event_deltas[]`, the early announcement is a separate event. Its top-level `type` is `event_start`, and the upcoming event's `type` and `id` sit inside a nested `event` object:

```json
{
  "type": "event_start",
  "event": {
    "type": "agent.message",
    "id": "sevt_01abc..."
  }
}
```

The app should match on `event_start`, confirm that `event.type` is `agent.message`, and create the card under `event.id`. A connection emits at most one `event_start` for each `event_id`, so that connection will not announce the same reply twice.